Not seeing the zero data retention (ZDR) program in the Amazon Bedrock console is no reason to escalate yet. When the page omits the program, **Request access** or **Opt in**, the AWS CLI is the fallback. The case that does go to your Anthropic account team, with the AWS account ID attached, is AWS not offering the program to the account. You learn that from the CLI request:

```bash
aws bedrock start-trusted-access-program-account-application \
  --program-identifier anthropic-zdr-platform \
  --region us-east-1
```

For such an account, it fails with `ResourceNotFoundException`.